**My SDK's guide shows extra fields only at the top of a request. How do I get `auth` into one item of `mcp_servers` for self-hosted Claude Managed Agents?**

Make `mcp_servers` itself the extra field. The SDK doesn't have the `auth` and `agent_token_header` fields, which tell the self-hosted server to send an agent identity token to an MCP server. The usual fix is to add one to the entry as an extra field. When your SDK shows extra fields only at the top level, send the whole list that way, with the field inside its entry:

```json
{
  "mcp_servers": [
    {
      "type": "url",
      "name": "tickets",
      "url": "https://mcp-gateway.example.com/tickets",
      "auth": {
        "type": "agent_token",
        "audience": "https://mcp-gateway.example.com"
      }
    }
  ]
}
```

Sending the request as plain JSON also works. The Python, TypeScript, Go, Java, PHP and Ruby SDK pages show how to send extra fields.